Testing with a tool call has prerequisites when you swap out a setup-created certificate authority (CA) on a Claude Enterprise MCP tunnel. The CA's fingerprint must differ from the old one you recorded. Helm installs must have no old pod remaining, and added Docker Compose hosts must each hold the new server certificate. When the two fingerprints match instead, leave everything unrevoked, review the conditions that the procedure lists, and go back to **Delete the stored CA**. These checks make up the step called **Check the new CA**.